Generic negotiation guidance is of limited use to someone facing a specific vendor and a specific deal. Advice that fits depends on the person's position: why the vendor values them, how urgent the agreement is, and which alternatives are available. Supplying those details in the prompt is the way to improve the recommendations that Claude makes when helping negotiate a contract.